During code review, a team lead at a call-analytics startup reaches the last line of a junior colleague's webhook check. The colleague has computed the signature they expect and is asking how to compare it with the one that arrived.

The webhook verification pattern in the Zoom Scribe batch example, part of the partner-built Zoom plugin for Claude in anthropics/knowledge-work-plugins, ends with that comparison. Its function `verifyZoomWebhook` converts both strings to Buffers, passes them to `timingSafeEqual` from the `crypto` module, and returns the result:

```js
import crypto from 'crypto';

function verifyZoomWebhook(rawBody, timestamp, signature, secret) {
  const message = `v0:${timestamp}:${rawBody}`;
  const expected = `sha256=${crypto.createHmac('sha256', secret).update(message).digest('hex')}`;
  return crypto.timingSafeEqual(Buffer.from(signature), Buffer.from(expected));
}
```

Here `signature` is the received value and `expected` is the one computed from the timestamp, raw body and secret. The lead suggests copying the final line exactly: `crypto.timingSafeEqual(Buffer.from(signature), Buffer.from(expected))`.